**`publish_policy` on `org_library_submission_resolved`**

On the `org_library_submission_resolved` activity in the Compliance API feed (`GET /v1/compliance/activities`), `publish_policy` describes how that particular skill or plugin submission to the organization library was resolved, whatever the organization's setting is. The value "review" means a library reviewer accepted or denied it. The value "open" means it was accepted on submission with no reviewer. The field is optional and nullable, and its enum also lists "off" and "unspecified".